Picking a prefix-mismatch setting does not end the monitoring work. On Claude API models with preserved thinking, such as Claude Haiku 5.5, a thinking block that no longer matches the conversation before it is either dropped or causes the request to fail, depending on whether `prefix_mismatch_behavior` is `"drop_block"` or `"error"`. Whichever value runs, the integration should keep a log of what it did. The evidence to capture is the 400 errors from failed requests or the response's `input_transformations` entries.